**Isn't schema-constrained output still experimental outside the direct Claude API?**

*A teammate says we shouldn't count on structured outputs if we switch to Microsoft Foundry or Google Cloud.*

Your teammate is mistaken. Structured outputs, the Claude feature that covers JSON outputs and strict tool use, has stable status on every one of these platforms:

* Claude API
* Amazon Bedrock, including bedrock-runtime
* Claude Platform on AWS
* Claude Models on Google Cloud (Anthropic managed)
* Claude Models on Google Cloud (Google managed)
* Microsoft Foundry

Both of the options that you mention are on the list, and both Google Cloud variants count. Keep the model version in mind separately, since some schema rules and limits differ on Claude 5.5 and earlier models.